`compact_before_next_turn` in Ruby, written `compact_before_next_turn()` in Python, is called on the Claude SDK tool runner to trigger on-demand compaction, which summarizes the conversation. After the current turn and its tool calls complete, the runner sends the compaction request and replaces its history with the returned message. TypeScript, Java and PHP use `compactBeforeNextTurn()`, while C# and Go use `CompactBeforeNextTurn()`. Create the runner with the `compact-2026-09-04` beta, as it doesn't add the beta itself.

```python
runner.compact_before_next_turn()
```